`read:compliance_user_data` is a Compliance API scope for an Enterprise Admin API key. It reads chats, files, projects and artifacts. It also reads session transcripts, organization users, group members and user preferences, the last of which is in beta. The scope works only while the Compliance API is on.